**Anthropic-managed versus Google-managed: same support for streamed summaries?**

*Q: Claude on Google Cloud comes in two flavors, and I expected one to lag behind on streaming thinking summaries. Does it? And how do other clouds compare?*

Neither lags. Streaming a summary of Claude's thinking is marked stable on Claude Models on Google Cloud (Anthropic managed) and on Claude Models on Google Cloud (Google managed). The feature has seven supported platforms in total, and all seven carry stable status. The remaining five are:

- Claude API
- Claude Platform on AWS
- Amazon Bedrock
- Amazon Bedrock (bedrock-runtime)
- Microsoft Foundry

None of the seven lists the feature as beta.